**Q: Users send us spreadsheets, and our Claude Managed Agents agent uses `bash` plus an API key to push the results upstream. It's been fine so far. Should we change it?**

Yes. An upload is untrusted input in Claude Managed Agents (beta), as are tickets and emails, and text inside it can tell the agent to use a tool it holds. `bash` runs any command, including requests to allowed hosts, and here it comes with a credential.

Replace `bash` with a custom tool that does one thing. Your application runs that tool, checks its input, and holds the key. If the agent has to keep `bash`, set its permission policy to `always_ask` and approve each call:

```python
{"name": "bash", "enabled": True, "permission_policy": {"type": "always_ask"}}
```